**Do I need a new token to get certificate renewal working again?**

Only if the setup component created the tunnel's certificate authority (CA). The question comes up when renewing the server certificate of a Claude Enterprise MCP tunnel stops with `run init first` or `setup did not finish the change to a new CA`. For a CA of your own making, a tokenless rerun of setup is enough. Whichever path you take, start the renewal a second time once setup is done. A skip at that point is expected when setup has issued a new certificate itself.